# How to catch Claude Code CLI failures in the TypeScript Claude Agent SDK

When the Claude Code process exits with a nonzero code, the TypeScript SDK rejects the `for await` loop over `query()`'s messages with a plain `Error`. No SDK error class exists to catch, so you wrap the loop and match on the message.

1. Put the loop inside `try`/`catch`. Here `messages` is the value that `query()` returned, and `handle` is your own function:

```typescript
try {
  for await (const message of messages) {
    handle(message);
  }
} catch (err) {
  const text = (err as Error).message;
  if (text.includes("Claude Code returned an error result")) {
    // read the CLI's report after the colon
  } else if (text.includes("Claude Code process exited with code")) {
    // nonzero exit
  } else if (text.includes("Claude Code process terminated by signal")) {
    // killed by a signal
  }
}
```

2. Treat `Claude Code returned an error result: <the CLI's own error report>` as the most informative case. It replaces the process-exit error, in Python as well as TypeScript, when the CLI reported an error result before exiting. Begin with the text after the colon and not with the exit.

3. For `Claude Code process exited with code 1. stderr: <tail of the CLI's stderr>`, remember that the ending appears when the CLI wrote to stderr and holds only the tail. Pass a `stderr` callback in the query options for the full stream. Signal kills use the same form, as `Claude Code process terminated by signal <name>`.

4. Expect launch failures to reject the iteration too. `Claude Code executable at <path> exists but failed to launch` means the configured script can't run or the `cwd` directory is missing. `Failed to spawn Claude Code process: <detail>` covers launch failures other than the script and native-binary "exists but failed to launch" cases.